**Choosing a host for the Agent Battle event server**

In Agent Battle, the Claude Managed Agents Minecraft workshop demo in anthropics/cwc-workshops, only the event server needs a public URL. Bots open outbound WebSocket connections to its `/relay/ws` endpoint, cloud agents reach them at `/p/<key>/mcp`, and participants set up no tunnels. The hosting decision therefore concerns one process, and its README offers four options.

**Pick Fly.io (option A) by default.** It is the recommended choice: the URL is stable, the cost is about $5 a month, deployment takes minutes, restarts are a dashboard button and a Tokyo region is available. The sequence is `fly launch --copy-config --no-deploy`, `fly volumes create event_data --size 1 --region nrt`, `fly secrets set` with keys from `openssl rand -hex 16`, and `fly deploy`.

**Pick Google Cloud Run (option B) to stay on GCP without adding a vendor.** Deployment uses `gcloud run deploy agent-battle` with `--source .`, `--allow-unauthenticated`, `--min-instances 1` and `--max-instances 1`, then `gcloud run services update` to set `PUBLIC_URL` to the printed address. Cloud Run has no persistent disk and board state sits in memory and on local disk, so the instance count stays at 1 and the admin panel's Download backup button is the safety net.

**Pick any Docker host (option C) if one is available.**

```bash
WORKSHOP_KEY=devkey ADMIN_KEY=$(openssl rand -hex 16) docker compose up -d
```

Something that terminates HTTPS goes in front, such as Caddy, an ALB or a cloudflared named tunnel, and `PUBLIC_URL` must be set.

**Keep `host.sh` (option D) for practice or a day-of emergency.** It needs no cloud account and runs the server on the current machine behind a cloudflared quick-tunnel. If that tunnel dies the URL changes, which is the failure the whole architecture exists to avoid.